**Seeing chats, files, logins and configuration changes in Claude Enterprise**

An organization on a Claude Enterprise plan may want to review what was said in chats, which files were uploaded and what projects contain. It may also want a record of who logged in, what admins did and which configuration changed. Both kinds of data come from the Claude Compliance API: the first group counts as conversation content, and the second arrives as activity feed events.